Two developers behind a hotel analytics web app want release notes they can skim from the Git log, so they ask Claude to write their commit messages in one style. An Agent Skill, a `SKILL.md` file of instructions that Claude loads when relevant, can teach that style by example. Anthropic's sample commit-message Skill uses three input/output pairs and closes with an explicit rule:

````markdown
**Example 1:**
Input: Added user authentication with JWT tokens
Output:
```
feat(auth): implement JWT-based authentication

Add login endpoint and token validation middleware
```

**Example 2:**
Input: Fixed bug where dates displayed incorrectly in reports
Output:
```
fix(reports): correct date formatting in timezone conversion

Use UTC timestamps consistently across report generation
```

**Example 3:**
Input: Updated dependencies and refactored error handling
Output:
```
chore: update dependencies and refactor error handling

- Upgrade lodash to 4.17.21
- Standardize error response format across endpoints
```

Follow this style: type(scope): brief description, then detailed explanation.
````

The pairs cover a feature, a bug fix and a chore. The third one has no scope in parentheses and uses a bulleted body, so the set shows some variation within the style.